**Checkatrade: a trades plugin in the Claude marketplace**

Checkatrade is a plugin for Claude, listed in the Claude marketplace at claude.com/marketplace/plugins/checkatrade. Its purpose is to let a person find local tradespeople in the UK and book fixed-price jobs while staying inside Claude.

The plugin links Claude to a pool of workers that the listing describes as "the UK's trusted network of vetted, reviewed tradespeople". That network spans a broad set of trades. Some deal with water, power and heat: plumbers, electricians and Gas Safe registered heating engineers. Others work on the structure and finish of a building, among them builders, roofers, plasterers, carpenters and joiners, tilers, painters and decorators, and kitchen and bathroom fitters. Handymen, locksmiths, gardeners and landscapers are named as well, and the listing adds that there are many more trades beyond these.

On the question of trust, the listing makes a specific claim: every tradesperson is background-checked and is rated by real customers. This statement comes from the Checkatrade listing itself, which offers it as the reason users can hire with confidence.

Two tools come with the plugin. They are named `findTradespeopleV1` and `bookExpressJobV1`, and the marketplace listing shows no others.